Efficiency-first model selection on Claude Platform means beginning with Claude Haiku 5.5 and upgrading only when necessary. It allows quick iteration, lowers development costs, and is often sufficient for many common applications. The approach is best for initial prototyping and development, applications with tight latency requirements, cost-sensitive implementations, and high-volume, straightforward tasks.